**Reviewing stacked branches in one run (Claude Code)**

A developer whose branch is stacked on other branches can have the whole set reviewed at once in Claude Code. The findings from that single run come back sorted under each branch, and with the `--comment` flag every finding is delivered to its own branch's pull request. The option that does this is `--stack` on the `/code-review` command, which Claude Code 2.1.352 added.

```
/code-review --stack --comment
```